A developer has installed QuickDesign's command-line tool and wants Claude Code to know how to operate it. She would also like to read those instructions before adding them.

The `@quickdesign/cli` npm package bundles a Claude Code skill: a `SKILL.md` file plus per-domain reference docs on image, video, Spy Brands, Brand DNA and UGC pipelines. The recommended install is `quickdesign init`, which copies the bundle into `~/.claude/skills/quickdesign/`. Claude Code picks it up on the next session, so she starts a new one afterward.

```bash
quickdesign init
```

To inspect the files or copy them by hand instead, she can open the bundled source at:

```
$(npm root -g)/@quickdesign/cli/skills/quickdesign/
```